The `canva` output preference in Anthropic's small-business plugin has a skill deliver a Canva Doc through the Canva connector, using two calls. First comes `generate-design` with design type `doc`, verbatim on and the full content in the query; it returns candidates, not a design. Then `create-design-from-candidate` runs on the first candidate and returns the design id and link handed back to the owner. Where the connector offers `create-design`, that replaces the pair. If Canva is not connected that run, the skill says so and falls back to the visual artifact.